To speed up several internal tools, a furniture retailer's network engineer suggests putting one caching proxy between those tools and Anthropic's audit endpoints, so that each response is downloaded once and reused by everyone.

That design does not suit the Access Transparency transparency log on Claude Platform. This log, currently in beta, is a signed, append-only record of Access Transparency events, read through the Compliance API under `/v1/compliance/transparency_log/`. Only the client that made a request may cache the response to it. Two headers say so: `Cache-Control` always contains `private`, and responses carry `Vary: x-api-key`.

The engineer should leave these endpoints out of the proxy's caching rules and put no shared cache in front of them. Each tool that wants to reuse a response keeps its own local copy and follows the `Cache-Control` value that came with it.